AI Fluency for Scientists (beta), a Claude Academy course, states three abilities that learners have by the end:

- Getting help analyzing sensitive data without sharing the data.
- Asking for answers that can be checked, with the code, assumptions and sources shown.
- Handing off a whole workflow and testing whether the result can be trusted.

Most of the course's lessons are hands-on exercises in Claude.